A finance assistant at a small fleet business has started asking Claude general questions about the company's electric vehicle charging account: which teams exist, how wallets and price groups are arranged, which sites have chargers. She wonders which part of her setup covers questions this broad. The company uses the Monta plugin for Claude, and the answer is its `monta-api` skill. That skill holds the core knowledge for working with the Monta API through the Monta MCP tools, the tools Claude reaches by connecting to Monta's hosted MCP server. Its description says it should be used whenever a user asks about Monta, EV charge points, chargers, charging sessions, sites, teams, wallets or price groups. Her questions fall within that range. The plugin needs a Client ID and Client Secret from Monta Hub.